An older nonconformance report (NCR) gets a cautious reading when it is missing newer fields: its `qty_suspect` figure for suspect parts is taken as possibly only a minimum, an escape of parts to a customer is not considered ruled out, and the output notes that the record predates the fields in question. This applies to a version 3 record without the version 4 fields. It is the degraded behavior specified for the `root-cause-capa` skill in the claude-for-manufacturing plugin's NCR contract, which lives in the anthropics/claude-plugins-official repository.